Upgrading a patent-search assistant to Claude Mythos 5.2 surfaces a 400 in one test: the case where the app drops its second-opinion model partway through a long chat. The team asks whether the error depends on their account.

On this model it does not. The Claude API's history-editing check is enforced for every account on Claude Opus 5.6, Claude Sonnet 5.6, Claude Fable 5.2 and Claude Mythos 5.2. Removing the advisor tool (beta `advisor-tool-2026-03-01`), or changing its `model` or `caching`, edits `tools` and invalidates the thinking blocks already in the history. On these four models that request returns a 400.

The exception is setting `thinking.block_binding.prefix_mismatch_behavior` to `"drop_block"` (beta `thinking-binding-controls-2026-08-01`) on the request with the edit and on every later one. Otherwise, keep the advisor unchanged for the whole conversation and make changes only in new ones.